**What do I lose if I delete the Claude artifact of a design system moved from standalone Claude Design? Can I move it again?**

Deleting removes its link, version history, comments, and any changes or sharing made in Claude. Don't delete it in these cases, because it can't be moved again:

- Its owner has left your organization.
- Someone other than the owner would do it. An admin or the Primary Owner can delete the artifact but can't move the design system.
- Artifacts, Design systems, or Claude Design is off for your organization or the owner's role.
- A payment is past due.
- You're on the Free plan.
- Your organization has the HIPAA-ready configuration.

If in doubt, contact support before deleting.